The author of a flashcard app that drills developers on cloud APIs is writing a card about the Claude job that reviews an agent's past conversations and rewrites its notes. The back of the card should state that job's data-handling status, and his draft says simply "none of the programs apply."

The job is a dream, a research preview in Claude Managed Agents that outputs a reorganized memory store. His draft misses one exception. Dreams are not eligible for HIPAA, and that status holds for every Managed Agents sub-feature. They are also not eligible for zero data retention (ZDR), except for self-hosted Managed Agents under Legacy ZDR. A correct card has two lines: HIPAA, not eligible; ZDR, not eligible apart from self-hosted Managed Agents under Legacy ZDR. The exception concerns ZDR only.